Tidying up a locksmith dispatch assistant, a developer notices what looks like a repeated typo: a keyword with a stray underscore at the end. She is about to delete the character with a project-wide find-and-replace.

The underscore is deliberate. Every Ruby object can already reach `Kernel#system` and `Kernel#send`, and names without the underscore would shadow those built-ins. The Anthropic Ruby SDK therefore spells the system prompt parameter `system_:` and the method `send_(`. Code for Claude Managed Agents, found under `client.beta`, uses these two forms throughout, so she leaves them alone.

Changing the assistant's instructions looks like this, where `agent` is the existing agent:

```ruby
updated_agent = client.beta.agents.update(
  agent.id,
  version: agent.version,
  system_: "You match lockout calls to the nearest available locksmith."
)
```